**A default that the translator never set**

An agent translates a novel chapter by chapter, and the developer wants earlier chapters condensed automatically once the conversation passes a certain size. The request has no custom summary text, yet it returns a 400 error.

The feature is compaction at a token threshold, and the agent runs on message threads in the Claude API (beta, header `message-threads-2026-08-12`), where the server keeps the conversation. Threads accept exactly one form: the `compact_20260112` edit with no `instructions` and with this setting:

```json
"pause_after_compaction": true
```

The developer had left that field out. Its default is `false`, so omitting it produces an unsupported form, and every form other than the accepted one gets a 400 error. Setting it explicitly fixes the request. The accepted form is available on the Claude API, Claude Platform on AWS, and Claude in Microsoft Foundry.